**Shutting down the Zoom Meeting SDK on Linux**

Releasing Zoom Meeting SDK resources on Linux takes three stages in the Zoom plugin's reference. First, the video and audio helpers each get an `unSubscribe()` call. Second, `DestroyAuthService`, `DestroySettingService` and `DestroyMeetingService` run for whichever services exist, and each pointer is reset to NULL afterward. Third comes `CleanUPSDK()`. The reference wraps these stages in a function named `CleanSDK()`, abbreviated here to one service.

```cpp
if (videoHelper) videoHelper->unSubscribe();
if (audioHelper) audioHelper->unSubscribe();

if (m_pMeetingService) {
    DestroyMeetingService(m_pMeetingService);
    m_pMeetingService = NULL;
}

CleanUPSDK();
```